A graduate student named Tomás runs Claude Code on his lab's Linux workstation. One of the tools he uses has to create user namespaces before it will run, and he wants to know which switch allows that for commands inside Claude Code's sandbox, and what flipping it costs.

The switch is `sandbox.allowNestedUserNamespaces`, which goes in Claude Code's `settings.json`. When it is set to `true`, sandboxed commands on Linux can create user namespaces. Chromium is the example Anthropic gives of a tool that needs them.

Anthropic states the cost directly in the Claude Code changelog. While the setting is on, code from a sandboxed command can end up running outside the sandbox. For that reason, Anthropic says, "don't rely on any of the sandbox's restrictions while it's on." Tomás should treat every one of those restrictions as unreliable for as long as the value is `true`.